**Phrasebook: from a stated need to the C# type in the Claude SDK**

Each entry starts with something a developer says and gives the matching construct in Anthropic's C# SDK for the Claude API. All of them use the non-beta types in `Anthropic.Models.Messages`.

**"I want Claude to read a document."** Add a `DocumentBlockParam` to the user message. Its `Source` is a `DocumentBlockParamSource`, a union satisfied by any one of `Base64PdfSource`, `UrlPdfSource`, `PlainTextSource`, `ContentBlockSource` or `FileDocumentSource`.

**"My PDF is already a base64 string."** Choose `Base64PdfSource` and set only `Data`. The media type (`"application/pdf"`) and the type (`"base64"`) are set automatically. The message content is a `List<ContentBlockParam>` with the document and the instruction:

```csharp
var message = new UserMessageParam {
    Content = new List<ContentBlockParam> {
        new DocumentBlockParam { Source = new Base64PdfSource { Data = base64String } },
        new TextBlockParam { Text = "List the action items in these minutes" },
    },
};
```

**"How many input tokens is this prompt?"** Await `client.Messages.CountTokens` with a model and messages, then read `InputTokens`, a `long`, from the `MessageTokensCount` that comes back:

```csharp
MessageTokensCount count = await client.Messages.CountTokens(new MessageCountTokensParams {
    Model = "claude-opus-5-6",
    Messages = [new UserMessageParam { Content = "Hello" }],
});
long inputTokens = count.InputTokens;
```

**"This call should run in fast mode."** Set the `Speed` property of `MessageCreateParams` to `Speed.Fast` and send it with `client.Messages.Create`, the regular non-beta path. This example uses `claude-opus-5-5`:

```csharp
var reply = await client.Messages.Create(new MessageCreateParams {
    Model = "claude-opus-5-5", MaxTokens = 4096,
    Speed = Speed.Fast,
    Messages = [new UserMessageParam { Content = "Suggest a title for this memo." }],
});
```